# Worked example: filling in matter.md for `acme-msa-2026`

The matter-workspace skill in the privacy-legal plugin (Anthropic's claude-for-legal repository) writes a `matter.md` file for each new matter, using answers from an intake interview. This example walks through the template for a matter whose slug, or folder name, is `acme-msa-2026`.

First comes a work-product header, which varies by role and is set by `## Outputs` in the plugin config. The title and four fields follow:

```markdown
# Matter: [Client] — [short description]

**Slug:** acme-msa-2026
**Opened:** [YYYY-MM-DD]
**Status:** active
**Confidentiality:** [standard / heightened / clean-team]
```

Under Parties, the file names the client and the counterparty. These entries reflect what the user declared at intake. The skill runs no conflicts check on them, since conflicts are the practitioner's or firm's job.

Matter type comes next, followed by Key facts. That part takes 2–5 sentences and should answer four questions: what the matter is about, who the stakeholders are, what's at stake, and what sets it apart from the default playbook.

Suppose this client's terms depart from the practice-level playbook. Those departures belong under Matter-specific overrides, which apply to this matter and only this matter. The template's own examples cover a liability cap, tone and governing law:

```markdown
## Matter-specific overrides

- LoL cap: client requires 24 months, not house standard 12.
- Tone: relationship-preserving — counterparty is a strategic partner.
- Governing law: must be English law, not Delaware.
```

Two parts close the file. Related matters lists connected slugs, each with one line on why it is related, and Notes on confidentiality comes last.